`from anthropic import AnthropicAWS` imports the beta Python client for Claude Platform on AWS. The package is installed with the `aws` extra:

```bash
pip install -U "anthropic[aws]"
```

```python
from anthropic import AnthropicAWS
```

The install can fail with a PEP 668 `externally-managed-environment` error on macOS with Homebrew Python or in another externally managed Python environment. In that case, create a virtual environment, activate it, and run the install inside it:

```bash
python3 -m venv .venv && source .venv/bin/activate
```